**Tool removal closes the call and spares the script**

Tool removal on the primary thread affects a waiting call and its script differently. In Claude Managed Agents (beta) with async tools, updating the agent's tools to remove the tool of a call that waits on you makes the server close that call. The script isn't ended. It receives the error and continues, so the session can turn `running` without any event from you. The close may be held until the thread next runs, such as after your next `user.message`. Confirming the call during that gap doesn't allow it.